**I've followed Quantium as a data science shop for years. How does that history carry into its AI consulting, and which industries does it see pulling hardest?**

Justin Spratt of Quantium told Anthropic that the data science work "is what gets us into the room." Two decades of building data assets for banks, governments, retailers and health organizations meant the data foundation, customer relationships and operational track record were already in place when AI arrived as a real category. Client conversations were often about acting on data Quantium had architected, built or managed. He called retail and financial services the usual suspects and named mining as a meaningful growth area too, because operational safety work at remote sites is checklist-heavy and investment-rich.